By default, Terraform refuses to destroy or replace a Claude skill managed through the Anthropic Terraform provider's `anthropic_beta_skill` resource, and both of those operations delete the skill. Anyone who does intend to remove or replace it has to turn the refusal off and apply that change first, before the destructive operation. The setting is the boolean `deletion_protection`, which is `true` unless it is set otherwise.

```terraform
resource "anthropic_beta_skill" "from_directory" {
  deletion_protection = false

  dynamic "file" {
    for_each = fileset(path.module, "runbooks/**")
    content {
      path   = file.value
      source = "${path.module}/${file.value}"
    }
  }
}
```